Hannah, an analyst at a software vendor, loads activity records about Claude Code configuration into a dashboard. One column mixes all the identifiers together, and she has been guessing which ones are teams and which are configurations.

The prefixes settle it. In Claude Compliance API activity records for Claude Code managed settings, returned by `GET /v1/compliance/activities`, both kinds of object have tagged IDs, meaning identifiers that start with a label for their kind. Settings profiles start with `cmsp_`, and user groups start with `rbac_group_`.

She will find `cmsp_...` values in `profile_id` and `catch_all_profile_id`, and `rbac_group_...` values in `group_id`. An `org_claude_code_managed_settings_assignment_deactivated` record carries one of each, as does every entry in the `ranked` array of `org_claude_code_managed_settings_assignments_updated`. Splitting the column by prefix gives her one list of groups and one of profiles.